**I assumed Asana created its Work Graph specifically to give AI agents something to work with. Is that right?**

No, the order was the reverse. According to Anthropic's September 29, 2026 article on Asana's human-agent teams, teams at Asana were iterating on ways to encode structure and accountability into how teams work together years before the company introduced AI agents. That effort ultimately produced the Work Graph® model. The model maps every task, project, goal, and conversation onto a web of relationships, with defined owners, contributors, and dependencies. It grew out of work on how human teams coordinate, and Asana's agents came afterward.